Attaching a Claude Tag Bundle to one Slack channel calls for the right identifier, and Slack's `channel_id` is the wrong one. Use the `id` of the channel object, recognizable by its `slch_` prefix and between 8 and 64 characters long. In the body of the Claude API's beta Attach Bundle request, that value goes in `slack_channel_id`, and `type` is set to `"slack_channel"`.